A novelist with months of drafting chats and a project full of character notes hears that Claude's layout is changing. She starts copying everything into a text file, afraid that her work will vanish or that she will be moved to a different model.

The copying is unnecessary. The change she heard about is the new look, a different layout for Claude on the web and in Claude Desktop. Her chats, projects, artifacts, plan, and models all stay the same when she moves to it. What differs is where things are found: older chats and artifacts are in Library, for example, and her projects are under Projects in the sidebar.

The new look is in beta and rolling out gradually on Free, Pro, Max, and Ultra plans. If she dislikes it, she can switch back to the old look from her computer.